**Lecture notes: content and metadata end at different times in the Claude Files API**

Each file held by the Files API has two parts. The content is the stored bytes, and the metadata is the record that `GET /v1/files/{file_id}` returns. Expiration treats the two differently.

*Setting the end point.* An upload can carry the form field `expires_in_seconds`, a whole number of seconds no lower than 3,600 (1 hour) and no higher than 7,776,000 (90 days). The upload is the only chance to set it, and the expiration cannot be moved later. The API reports the result as `expires_at`, an RFC 3339 timestamp. Without the form field, `expires_at` is `null` and the file stays until `DELETE /v1/files/{file_id}` removes it. Requests that still send the `files-api-2025-04-14` beta header do not receive `expires_at` at all.

*What happens to content.* At `expires_at`, the content stops being retrievable and leaves the storage quota. A Messages request that refers to the file fails before inference begins, and `GET /v1/files/{file_id}/content` answers with a 404 error. That code differs from the 400 error returned for an attempt to download a file you uploaded yourself.

*What happens to metadata.* The record stays readable for as long as 30 days, showing an `expires_at` in the past, and list responses keep including the file during that window. Seeing a file in a list is therefore no proof that it is usable. Code has to compare `expires_at` with the current time.

*What expiration does not promise.* It is a lifecycle feature and gives no guarantee of deletion, because the underlying content may be retained for a limited period for safety review before it is permanently deleted. A `DELETE` request removes a file before its scheduled expiration, and on an expired file it clears the metadata immediately.